Category 2, Adjustments Required, in the `reconciliation` skill of Anthropic's finance plugin (anthropics/knowledge-work-plugins) contains reconciling items that need a journal entry to correct. Five types are listed: unrecorded bank charges (bank fees, wire charges, returned item fees), unrecorded interest income or expense, recording errors (wrong amount, wrong account, duplicates), missing entries where a transaction in one system has no counterpart in the other, and classification errors. The prescribed action is to prepare an adjusting journal entry that corrects the general ledger (GL) or the subledger.